**Fresh-run confirmation of prompt edits on tau2-bench retail**

Fresh-run confirmation, which the Claude API skill's `hillclimb` search applies to its results, exposed two prompt edits whose early scores did not last. In Anthropic's September 6, 2026, searches on tau2-bench retail with Claude Sonnet 5, an order-lookup edit at `low` effort scored 79.8% over two runs and then 74.3% over three new ones. An accuracy edit in the second search also reached 79.8% on two runs, fell to 73.7% on three fresh runs, and was reverted. Unchanged starting configurations varied by as much as 5 tasks in 57.